**Do I have to download the whole Compliance API Activity Feed and throw away everything that isn't an attestation change?**

No, the request can do the filtering. Call `GET https://api.anthropic.com/v1/compliance/activities` and add `activity_types[]=org_security_control_attestation_updated`. The response then contains only Security posture activities, the entries recorded when an attestation about a security control is made or changed.

Two more parameters shape the read. `created_at.gte` sets the earliest `created_at` you want, and `order=asc` puts the oldest activities first. Before URL encoding, the parameters look like this:

```text
activity_types[]=org_security_control_attestation_updated
created_at.gte=2026-10-20T00:00:00Z
order=asc
```

The call needs a Compliance Access Key that covers the organization and holds the `read:compliance_activities` or `read:org_audit` scope.